**Hooks in a Claude Code plugin**

Hooks are event handlers that a Claude Code plugin defines as JSON configuration. The plugin-structure skill in Anthropic's plugin-dev plugin gives two places for them: the file `hooks/hooks.json`, or inline in the plugin manifest, `plugin.json`. Registration is automatic and takes place when the plugin is enabled. After that, each hook executes automatically in response to Claude Code events.